Some hosts cannot read another process's memory use, so the standalone proxy of Anthropic's Sandbox Runtime (srt) can report its own. At a chosen interval, `srt-proxy` prints its resident set size in bytes on stderr:

```
srt-proxy rss <bytes>
```

The interval is a positive integer number of milliseconds, set in the environment variable `SRT_PROXY_REPORT_RSS_MS`. Logging to stderr is turned on with the `--debug` flag.